With a role ID in hand, a Claude Enterprise administrator fetches that one custom role through `GET /v1/organizations/rbac_roles/{rbac_role_id}`. Without one, `GET /v1/organizations/rbac_roles` returns the organization's roles as `rbac_role` objects, each showing `id`, `display_name`, `created_at` and `updated_at`. An Enterprise Admin API key with `read:members` covers either request. Python exposes the pair as `retrieve` and `list` on `client.beta.organization.rbac_roles`:

```python
client = anthropic.Anthropic()

role = client.beta.organization.rbac_roles.retrieve("rbac_role_01CdEfGhIjKlMnOpQrStUv")
print(f"display_name: {role.display_name}")

roles = client.beta.organization.rbac_roles.list(limit=20)
```